Before recommending a writing aid to her department, an engineering manager at a logistics company wants to know which kinds of material it handles. Her teams produce project introductions, endpoint references, on-call procedures, design write-ups and guides for newcomers.

The `documentation` skill in Anthropic's Engineering plugin (repository anthropics/knowledge-work-plugins) covers five document types: README, API documentation, runbook, architecture doc and onboarding guide. They line up with her list in order. The skill's aim is documentation for different audiences and purposes, and each type has its own outline. A README has a quick start, API documentation has an endpoint reference, a runbook has rollback steps, an architecture doc has key decisions and trade-offs, and an onboarding guide has environment setup. She can check each team's output against the matching outline.